An indie game studio has a small hand-written HTTP client for the Claude API. A programmer is extending it so that an agent can test level-generation scripts inside a hosted container. He has listed the endpoints he needs, and now asks whether these requests must carry anything his ordinary calls lack.

They must. The hosted container comes from Claude Managed Agents, through a cloud environment: a `type: cloud` configuration that he creates once and references by ID when starting each session. Cloud environments are in beta on every model, and they require one beta header, with this exact value:

```
managed-agents-2026-04-01
```

His client should send that value with its Managed Agents requests, such as those to `/v1/environments` and `/v1/sessions`. The date is part of the identifier, so storing the full string as one constant helps avoid typing errors.